**What should I check on a host before enabling Anthropic's git proxy?**

A Claude Code self-hosted runner (public beta, Team and Enterprise plans) has three requirements for `--use-anthropic-git-proxy`, the flag that has Anthropic serve git for its sessions:

- **Claude Code v2.1.267 or later.**
- **`--capacity 1`**, which is the default. Each runner process handles one session at a time, so run more replicas for parallelism.
- **Git 2.32 or later**, because older git ignores the per-session git configuration the runner sets up for the proxy.

The runner refuses to start when the capacity or git requirement is unmet. Also run it as a dedicated user or in a container, never as your own user, since the flag deletes and replaces that user's global git config.